**Q: I figured language models only manage flat, one-tab tables. Could Claude Opus 5 really build a linked sales forecast workbook, plus slides in our house style?**

That assumption doesn't fit Claude Opus 5. It generates and works with complex, multisheet spreadsheets that contain non-trivial formulas, so a forecast spread over several sheets is the kind of office task it handles. It also produces well-structured slide decks. The house style is the part you have to supply: prompt Claude Opus 5 with any specific styles or templates it needs to follow, for the workbook as well as the deck.